**Am I right that Benchling's Data Entry Assistant is meant to cut mistakes as well as save time?**

Yes. Benchling co-founder Ashu Singhal described the problem this way: "Almost always in these external study data transcription processes there's some data error that happens." Data Entry Assistant, which turns study reports and instrument files into structured records, automates that transcription with Claude. Anthropic's case study on Benchling says the automation significantly reduces these errors and helps prevent mistakes that would otherwise cascade through the research process. The claim is a reduction in errors, and the case study does not say they disappear.